**Forum answer: two Docker Compose hosts, one wrong MCP tunnel ID**

> Our Claude Enterprise MCP tunnel runs on Docker Compose on a first host plus an added host. The tunnel ID is wrong. Do I write a new connect token on both machines now?

No. Start with the first host only. Have an Owner read the values on the correct tunnel's page, then fix `TUNNEL_ID` in the first host's `.env`, along with `TUNNEL_DOMAIN` if it's also wrong. Leave the edit undeployed. Helm users would change `tunnel.id` and `tunnel.domain` instead.

Next, find out whether you need credentials at all. You could move straight to deploying if only the domain had been wrong, but your ID is the problem. That leaves the other shortcut, which requires all three of these:

- The correct tunnel's page has this install's connect token.
- Your certificate authority (CA) fingerprint is on that page, not revoked.
- Setup never passed using a different tunnel's setup token.

If the connect token isn't on that page, ask the Owner for one there. Save it on the first host, from the deployment directory:

```bash
(
  sudo -v && printf 'Connect token: ' && read -rs TOKEN; echo
  [ -n "$TOKEN" ] && printf %s "$TOKEN" |
    sudo install -m 0400 -o 65532 -g 65532 /dev/stdin data/connect-token &&
    sudo ls -l data/connect-token
)
```

Read the listing before you continue. It should show the current time and a file size greater than zero.

The added host holds off on storing a token until a later step of the procedure tells you to do it there.